Priya is hosting a birthday dinner. While she cooks, she wants the same song playing in step in the kitchen and the dining room. Once the guests sit down, the kitchen should drop out, and after dessert the music should follow everyone to the living room.

The Sonos plugin for Claude handles each step. It can group and ungroup rooms for synchronized multi-room listening, and it can move music from one room to another. Among the tools it lists are `add_players_to_group`, `remove_players_from_group` and `move_audio_to_players`. Going by their names, the first suits joining the kitchen and dining room, the second suits taking the kitchen out again, and the third suits sending the music to the living room. Priya can ask for these changes in her conversation with Claude.